Revising one paragraph of a draft usually means explaining which passage is meant. In Claude Cowork, a Markdown document that Claude has drafted can be revised without that explanation in the task thread, because highlighting the passage tells Claude where the change belongs. After selecting the words, the user clicks "Edit with Claude" and types what should change, and the edit lands at the marked spot.